**A tool setting that works on all Claude models**

Claude Fable 5.2 and 5.1, Mythos 5.2 and 5.1, Opus 5.6 and 5.5, and Sonnet 5.6 and 5.5 return a 400 error for forced tool use, meaning a `tool_choice` type of `any` or `tool`. On models that do accept forcing, such as Claude Opus 5, the forced response has no explanation or thinking ahead of the call. A developer who wants support on every model, with room for Claude to think or explain first, leaves `tool_choice` in the Messages API set to `auto`. All of the alternatives to forcing start there.